**Questions and answers on the stages of Zyte Web Data**

*What happens when someone runs `/scrape` in the Zyte Web Data plugin for Claude Code?*
The command leads the user through five stages that end in a Scrapy spider, a program that crawls a website and extracts data. First the extraction schema, which describes the fields to collect, is defined. The website's structure is analyzed second, and a Scrapy project is created third. Page object code is generated in the fourth stage, and the spider is assembled in the fifth.

*Can the plugin handle pages that depend on JavaScript?*
According to its marketplace listing, yes. When analyzing target pages, it supports JavaScript-rendered content as well as static HTML, via the Zyte API.

*Does the new project come with its dependencies?*
The listing says projects are scaffolded with all necessary dependencies. These include `scrapy-poet`, `scrapy-zyte-api` and `web-poet`.

*Is it possible to run one stage by itself?*
Individual stages are available as standalone skills. Three are named:

```
/scrape-define
/scrape-spec
/scrape-codegen
```

Building a schema is the job of `/scrape-define`. Exploring and validating a site falls to `/scrape-spec`, and `/scrape-codegen` generates the extraction code.